Elena works on a Mac with an old codebase in which many files use legacy text encodings and aren't valid UTF-8. She has heard that searching such files can leak memory on macOS, and she asks whether Claude Code's repository searches take that into account.

Claude Code version 2.1.314 made a macOS change for this case. In most commands that Claude runs, `git grep` now uses the C locale. The purpose is to avoid a reported memory leak in macOS's regex library on files that aren't valid UTF-8. Two qualifiers matter for Elena: the leak is described as reported, and the change covers most commands that Claude runs, not all of them. It concerns Claude's commands, so it says nothing about a `git grep` she types in her own terminal.